The record in the `openshell-policy` quickstart (anthropics/claude-quickstarts) centres on a single ledger. Each proof that a policy fits its signed ceiling, each decision, each stop and each change of policy becomes one line in it. Alongside the ledger, the quickstart keeps every connection that NVIDIA OpenShell allowed or denied. All of these entries carry the session and the agent that they concern.